**Q: The toolkit Claude made is great internally, but it's useless for recruiting, right? I'd have to start from scratch for anything public-facing.**

You don't need to start over. Continue the conversation and ask Claude to use the program design toolkit, the planning workbook it already built, to create external-facing materials for recruiting participants and engaging stakeholders. Two good requests:

- **A one-page program overview** for potential participants, explaining what the program offers, who is eligible, the benefits and how to apply. You can ask for it to be visually appealing and accessible to your audience, such as young adults.
- **An FAQ document** answering common questions from participants, employers and funders about program structure, expectations, costs and outcomes.